**Excluding dynamic prompt sections from the command line**

Agent SDK code keeps the `claude_code` preset's system prompt identical across sessions with `excludeDynamicSections` in TypeScript or `exclude_dynamic_sections` in Python, which relocate per-user context to the first user message for better cache sharing. Someone who runs Claude Code in non-interactive CLI mode instead of through the Claude Agent SDK has a counterpart: the flag `--exclude-dynamic-system-prompt-sections`.